Naming your own backup models for a classifier-refused Claude API request works under either of two beta headers, while asking for automatic routing works under just one. A request with `"fallbacks": "default"` needs `server-side-fallback-2026-07-01`, because the earlier `server-side-fallback-2026-06-01` answers that value with a 400 error. No third option exists: a `server-side-fallback` header other than these two makes the `fallbacks` field fail with a 400. Both headers belong to server-side fallback, a beta feature.